Whether an Etsy price is set too high or too low, and what other sellers are charging, are questions that the Competitor Shop Tracker for Etsy plugin for Claude addresses with a dedicated skill. The method is a comparison between the seller's own price and what top Etsy listings ask for the same kind of product. In the plugin, that skill is called compare-prices.